Whether the bot in the Zoom plugin's Zoom Video SDK example for Linux should carry on is held in a single flag. It starts out true when a `BotDelegate` object is constructed. Outside code reads it through `isRunning()` and clears it by calling `stop()`, since the member itself is private. That flag is the atomic boolean declared as `std::atomic<bool> running_`.

```cpp
BotDelegate() : running_(true) {}
bool isRunning() const { return running_; }
void stop() { running_ = false; }
// private:
std::atomic<bool> running_;
```